The managing partner of a venture capital firm plans to hand the AI rollout entirely to the IT contractor: buy the licenses, install the tools, send an email. The firm's head of people thinks something is missing and looks for support.

She finds it in Anthropic's guide "The AI investment firm". The guide says that reaching the point where Claude takes the first pass on routine work is "a people and process change as much as a technology change." It also describes what shifts for staff: employees can take on work they used to delegate, and work they never had time for.

On Anthropic's view, then, installing software covers only the technology part. The head of people can argue that the plan also needs to address the firm's processes and what each employee does.